A third-grade teacher considering a move into lesson writing fears that AI would leave her only dull cleanup work. Tim Novikoff, founder of the AI tutoring platform Super Teacher, described a different split at his company, whose content creators are former elementary school teachers. In Anthropic's case study he said Claude lets engineers focus on high-level development while content creators concentrate on the most fulfilling aspects of their jobs rather than routine tasks. Claude produces first drafts of lessons, and the former teachers enhance that AI-generated content with "vibrant graphics, music, sound effects, and age-appropriate humor," which Novikoff called "the type of work they love to do."